An admin for a news-summarizing browser extension has finished reviewing organization members and wants her terminal back to normal. She had unset `ANTHROPIC_API_KEY`, run `ant auth login --profile admin --admin`, and exported `ANTHROPIC_AUTH_TOKEN`.

In `ant`, the Claude API's command-line tool, that sign-in made `admin` the active profile, the one commands use by default. With another profile available, she reactivates the earlier one. The admin credential remains on disk, so she can also revoke its tokens on the server and delete it if her next admin session won't need it:

```bash
ant profile activate default
ant auth logout --profile admin
```

If `admin` were her only profile, she would run `ant auth logout --all`, which revokes tokens and removes all profiles and credentials.

The variable changes affect only that shell. She closes it, or unsets `ANTHROPIC_AUTH_TOKEN` and restores `ANTHROPIC_API_KEY` if she uses one.